A seventh-grade teacher wants a way to show whether students' thinking actually moved during a single class period. The typical ELA arc for grades 6–8 in Anthropic's `k12-lesson-plan-creation` skill, a band titled "Literary and Rhetorical Analysis," links the opening and closing phases to show that change.

The arc, which the skill scales to the teacher's request, runs Launch → Close Reading → Structured Discussion → Vocabulary & Craft → Writing Task → Formative Check. The Launch poses a compelling question, and students answer it in a brief quick-write that they do not share. After reading, discussing and writing, they come back to it. The Formative Check returns to that Launch quick-write and asks: "how has your thinking changed, and what evidence would you cite now?"